**Why a subagent's helpers run on Haiku under an Opus session**

An Opus main conversation in Claude Code can have work done on Haiku two levels down. If it starts a reviewer on Haiku, and the reviewer then spawns a fork, a built-in Explore, Plan, or general-purpose subagent, or a custom subagent whose `model` is `inherit` or absent, each lands on Haiku by default. These are nested subagents, and their default is the spawning subagent's model, not the main conversation's. To put a nested subagent you define on something else, name that model in its definition:

```yaml
model: opus
```